A salaried engineer wrote a fix for the Anthropic SDK for Rust during working hours, and his employer has rights to the intellectual property he creates. Before sending it, he reads section 4, Legal Entitlement, of the project's Individual Contributor License Agreement v2.2. Every Contributor represents there that they are legally entitled to grant the license. Because his employer's rights include his Contributions, he also represents that one of three things is true: he has received permission to make Contributions on behalf of that employer; the employer has waived such rights for his Contributions to Anthropic, PBC; or the employer has executed a separate Corporate CLA (Contributor License Agreement) with Anthropic, PBC. Any one of the three satisfies the section, so he asks his manager which applies.